# Pull request review: a Go reporting service, July 1, 2025

The change under review updates a service that sends sales files to the Claude Messages API through Anthropic's Go SDK, with extended thinking (step-by-step reasoning) enabled.

**Comment 1, dependency note.** The README calls the Go SDK a beta. That was true from March 31, 2025, when it moved up from alpha, until May 22, 2025, when its first stable release came out. The line about sibling services needs fixing too. Java went stable on March 31, 2025, and Ruby, which entered beta on April 9, went stable on May 21.

**Comment 2, model choice.** The configuration still selects Claude Opus 3. Its deprecation was announced yesterday, June 30, 2025. Since this service wants extended thinking, the candidates are Claude Opus 4 and Claude Sonnet 4, which launched with that capability on May 22, 2025.

**Comment 3, sampling.** The request body contains this nucleus sampling setting:

```json
"top_p": 0.9
```

With extended thinking enabled, the values permitted from May 22, 2025 were those between 0.95 and 1. A value of 0.9 is below that range, so it should be raised.

**Comment 4, file analysis.** The description proposes building a separate service to run calculations on the sales files. Two features launched on May 22, 2025 overlap with that plan. The code execution tool let Claude run Python code in a secure, sandboxed environment, and the Files API let developers upload files and reference them in the Messages API and in that tool. Both launched in beta, which the description should state if the team adopts them.